**My tunnel has only one active certificate. Surely the Claude API will refuse if I try to archive it?**

It won't refuse. The Claude API's Tunnels API permits archiving a tunnel's last non-archived certificate through `POST /v1/tunnels/{tunnel_id}/certificates/{certificate_id}/archive`. Archiving removes the certificate from the set Anthropic trusts for that tunnel, and once no non-archived certificate is left, the tunnel rejects MCP traffic. It keeps rejecting that traffic until a new certificate is added.

To avoid the interruption when replacing a certificate, add the new one first, so that the one you archive isn't the last. This behavior belongs to a research preview API that requires the `anthropic-beta: mcp-tunnels-2026-06-22` header and may change without a deprecation period.